User accounts in an Enterprise Admin Console deployment of Claude Desktop are stored by Anthropic, with each person's name and work email, group membership, and administrator roles. Join requests and invitations are stored too, including the invited person's email address and role. Anthropic also stores **Organization settings** other than the Claude Desktop configuration, such as the organization's name and logo, allowed email domains, how people can join, the IP allowlist, session length, the help contact's name and email address, and single sign-on and SCIM connections.